**Q: Our integration has always read `id` from the response after deleting a file with the Compliance API. That's still the right field, isn't it?**

Not anymore. In the response from `DELETE /v1/compliance/apps/chats/files/{claude_file_id}`, the Delete file endpoint of the Claude API's Compliance API, `id` is deprecated. The field to use is `claude_file_id`, which holds the ID of the deleted file.

Switching changes nothing about the data you get, because `id` always has the same value as `claude_file_id`. A response shows the two side by side:

```json
{
  "claude_file_id": "claude_file_xyz789",
  "id": "claude_file_xyz789",
  "type": "claude_file_deleted"
}
```

Update the integration so that it reads `claude_file_id` wherever it currently reads `id` from this response.